AfterShip Channels for TikTok Shop, a Claude marketplace plugin, supports affiliate promotion in addition to its commerce features. Its listing says sellers can use it to discover relevant creators and influencers, find the right partners for their products and video content, and prepare creator outreach. The listing describes all of this as "a native part of your AI workflow".